Late in a sprint, a QA engineer who reads code more often than he writes it needs to trace a bug through an unfamiliar TypeScript service. He does not want to memorize special syntax to get help from Claude Code. With the TypeScript LSP plugin installed, he can use ordinary requests. To see where a function is written, he asks Claude to "go to the definition of this function". To learn where a value is used, he says "find all references to this variable". Before passing a fix along, he asks Claude to "check for type errors in this file". The plugin's language server, running in the background, supplies the real-time code analysis for TypeScript and JavaScript files.